**Finding a meeting slot and approving it before it posts**

To have Claude find open time and let you confirm it before teammates see it, post `@Claude find a free 30-minute slot on my calendar Thursday afternoon` in a Slack channel. Answer the private prompt in the thread with **Allow with review**. Using your account's access, Claude checks your calendar and presents a slot, which reaches the thread after your approval. In Claude Tag, this works through a personal connector, here Google Calendar connected on your claude.ai account.